A property-management company uses Claude Opus 4.7 for three jobs: turning tenant emails into repair tickets, drafting monthly owner letters, and reviewing disputed invoices. Every job runs with identical settings, and the developer wants spending to match difficulty.

The effort parameter, `output_config.effort` in the Messages API, controls how many tokens Claude spends on a response. On Claude Opus 4.7, `low` is efficient but works best on short, scoped tasks, so it suits the tickets. If a `low` task has several sections, give it an explicit checklist. `medium` serves the average workflow that wants good results at lower cost, such as the letters. `high` targets advanced use cases and is often the best balance of quality and token efficiency, which fits the invoice reviews.

For the letters, the Python SDK call to `client.messages.create` includes:

```python
output_config={"effort": "medium"}
```